A university research office logs every change to a staff member's monthly Claude cap and wants an undo button beside each entry. Its developer needs to know what comes back after a change so the log can store the right fields.

Setting a per-user override with `POST /v1/organizations/spend_limits` in the Spend Limits API returns the spend limit object:

```json
{
  "type": "spend_limit",
  "id": "spl_01RsTuVwXyZaBcDeFgHiJk",
  "created_at": "2026-05-11T10:02:44Z",
  "updated_at": "2026-05-11T10:02:44Z",
  "scope": { "type": "user", "user_id": "user_01AbCdEfGh" },
  "amount": "75000",
  "currency": "USD",
  "period": "monthly"
}
```

The `spl_`-prefixed `id` is what `DELETE /v1/organizations/spend_limits/{spend_limit_id}` takes to remove the override later. `amount` is in minor units of `currency`, here $750.00, and `period` is the recurring window in which spend resets. Both calls are for Claude Enterprise organizations only and need an Enterprise Admin API key with `write:spend_limits`.